**Amazon Bedrock, Microsoft Foundry and cross-model thinking**

Amazon Bedrock and Microsoft Foundry handle model switches with preserved thinking just as the Claude API and every other platform do. If one Claude model reads the `thinking` blocks another model produced, it reads them on each platform that offers both models. Older lists that limit this to named platforms are out of date. Account rules still apply to replayed blocks.